A technical writer gets back a review of her notebook with a single number at the top and wants to know how it was built. If the review came from the cookbook-audit skill in the anthropics/claude-cookbooks repository, that overall score is out of 20, and it is made of four dimensions, each scored out of 5.

The first is Narrative Quality and the second is Code Quality. Technical Accuracy comes third, and Actionability & Understanding is the fourth. In the report's Detailed Scoring part, every dimension appears as its own heading in the form `X/5`, followed by a brief justification with specific examples, so she can see where points were lost. The skill's workflow instructs that scoring guidelines be applied objectively, after the automated checks and a manual review against `style_guide.md`.